Solvers of a crossword-hint tool ask for a nudge, then a bigger one. Its author, working in Python, wants follow-ups to upload only the new request and would rather not assemble message lists by hand.

The Python SDK's helper for message threads (beta) fits. It accepts the same fields as a Messages request, and creating it sends nothing:

```python
client = anthropic.Anthropic()

thread = client.beta.messages.thread(
    model="claude-opus-5-6",
    max_tokens=1024,
    system="Give crossword hints, never the full answer.",
)

thread.send({"role": "user", "content": "Hint for 'Nocturnal hunter', 3 letters?"})
reply = thread.send({"role": "user", "content": "What's the first letter?"})

for block in reply.content:
    if block.type == "text":
        print(block.text)
```

Each `send` is one turn. The first creates the server-side thread, and the second continues it with just the new message. The helper adds the beta header, and the returned message's `text` blocks hold Claude's words.